**A `false` that works in your own files but not in the team's shared file**

For three Claude Code keys, the off value beats a `true` from the managed source that otherwise wins, provided it's in the right place. Your user file `~/.claude/settings.json`, the local file `.claude/settings.local.json`, `--settings`, and any of your organization's managed sources all qualify. Committing `false` to `.claude/settings.json` has no effect. The keys are `syncClaudeAiPlugins`, `syncClaudeAiSkills` and `useAutoModeDuringPlan`, and the last one has situations in which a `false` from user or local settings isn't applied.

```bash
claude --settings '{"useAutoModeDuringPlan": false}'
```